**Signing in to Vertex AI or Foundry from Claude Code without gcloud or az**

Organizations managed in Anthropic's Enterprise Admin Console can replace gcloud or az with a sign-in inside Claude Code. On Vertex AI the method is Workforce Identity, and on Foundry it is Microsoft Entra ID. Both were released on December 10, 2026, in Claude Code 2.1.345, and people reach them through the `/login` command.